**A conversation about turning thinking down on Claude Sonnet 5.6**

Two developers were discussing a short classification job written with the Anthropic C# SDK. Thinking, the reasoning Claude does ahead of its answer, is configured through the `Thinking` property of `MessageCreateParams`.

**Junior:** The task is simple. Can I send `ThinkingConfigDisabled`?

**Senior:** Not to Claude Sonnet 5.6. Thinking is always on there, and also on Claude Opus 5.6 and Claude Opus 5.5. Disabling it gets a 400 whatever the effort level, and so does a thinking budget.

**Junior:** Our Claude Opus 5 job disables it without errors.

**Senior:** Claude Opus 5 allows that only at effort `high` or lower. Raise that job to `xhigh` or `max` and it will return a 400. On that model thinking is on by default rather than always on: with `Thinking` omitted, it runs adaptive thinking. Opus 4.8 and 4.7 were different, since leaving the property out meant no thinking.

**Junior:** What do I adjust on Claude Sonnet 5.6, then?

**Senior:** `OutputConfig.Effort` sets the depth of thinking on those three always-on models. It starts at `medium` on them. Claude Opus 5 starts at `high`.

**Junior:** And what goes in `Thinking`?

**Senior:** Either nothing or `ThinkingConfigAdaptive`, which amounts to the same thing on these models. Adaptive means that Claude decides when and how much to think. To see summarized thinking text, put this in the request:

```csharp
Thinking = new ThinkingConfigAdaptive { Display = Display.Summarized },
```

**Junior:** Isn't the type `ThinkingConfigParam?`, though?

**Senior:** It is, and it converts implicitly from each concrete variant class, so that line needs no wrapper.